**Proven** is the label that the Claude Console shows once you've demonstrated control of the domain of a Sign in with Claude OAuth app (beta). To reach it, take the TXT record that **Prove your domain** gives you and add it where you manage the domain's DNS. Click **Check**, and when the domain reads **Proven**, click **Continue**. A DNS change can need up to 48 hours to take effect, so start well before the app has to be live.